**Five wrong assumptions about Claude thinking with tools**

Each correction applies to an agent on the Claude API that pairs `claude-opus-5-6` and adaptive thinking with a tool, as in Anthropic's inventory agent tutorial.

**"The first response holds the answer."** When `claude-opus-5-6` decides to call a tool, the response stops at the tool call and has no final answer. Your code must run the tool and return the result.

**"Every response opens with thinking."** A thinking block leads the response only when one exists. If the next step is obvious, the model can skip it, so code should not treat the first block as guaranteed thinking.

**"Remarks before a tool call are always text."** Such a note arrives as a text block, except when it is a progress update, in which case it appears as thinking.

**"Thinking blocks can be tidied before they are sent back."** Editing or rebuilding them produces a 400 error from the API. In the Python SDK, add the complete response to the history before the tool result:

```python
messages.append({"role": "assistant", "content": response.content})
```

**"It works only on the Claude API, with no zero data retention option."** Thinking across tool calls is stable on the Claude API, Amazon Bedrock (bedrock-runtime included), Claude Platform on AWS, Claude Models on Google Cloud in both the Anthropic managed and Google managed forms, and Microsoft Foundry. It is also eligible for zero data retention (ZDR), although Covered Models are subject to restrictions.